**"Is this photo real or AI-made?"**

A user pastes a landscape picture into a chat app and asks whether a camera or a generator produced it. Whatever Claude Sonnet 5.6 or any other Claude model answers could be wrong, because telling AI-generated images from authentic ones is beyond what Claude can determine. The app should not treat that answer as a verdict on fake or synthetic content. Anthropic lists this among the limitations of Claude vision under the heading of AI-generated images.